# How to Run the Outsider Test on an AI Model

The Outsider Test is an exercise from Claude Academy's AI Capabilities and Limitations course. It maps where an AI model's knowledge is well-stocked and where it is thin in your own field.

**Step 1: Prepare.** Choose one task from the list of tasks you might give an AI model. For that task, write down two mainstream, well-documented, stable topics; two niche, local, recent or rapidly evolving topics; and one default assumption that outsiders to your field often get wrong.

**Step 2: Probe coverage.** Ask about one mainstream topic and one niche topic. Compare the answers for depth and accuracy, and check whether the model expresses uncertainty differently or sounds equally confident in both.

**Step 3: Probe staleness.** Pick something that you know changed recently, such as a regulation update, a tool release, a leadership change or a revised standard. Record whether the model acknowledges its knowledge cutoff (the date at which its training knowledge stops), presents old information as current, or declines to answer.

**Step 4: Probe default assumptions.** Ask a question that would expose the outsider's view, and do not name the assumption in the question. Asking for a description of the typical customer in your field is one way to do it. Note what the model treats as normal.

**Step 5: Annotate your task list.** Mark each task according to whether you can lean on the model's own knowledge or must bring the knowledge yourself through context, documents or search.

**Stretch goal.** Turn on web search and repeat Step 3. The difference between the two answers shows retrieval in action.